Blocked by default is the state of some write tools in Claude's Microsoft 365 connector for Team or Enterprise organizations that were using the connector before write tools or the Teams write tools launched. Write tools let Claude send, create, or update content in Microsoft 365. The default block lasts until at least December 9, 2026. An admin can turn such a tool on right away by setting it to Always allow or Needs approval. Changing the connector's default restriction to No restriction doesn't turn it on.